**Q: Besides RFPs, contacts and vendor spend, what else can Civic IQ search?**

Along with pre-RFP signals from public meetings, Civic IQ's Claude marketplace listing names three further kinds of search. One covers public contracts and purchase orders. Another finds government agencies near a location. The third returns signals from the digest workspaces that you have saved in Civic IQ, where signals are projects that agencies discuss in public council and board meetings. Check your plan before relying on these, because contracts, nearby agencies and digest workspaces are all part of Civic IQ's paid plans. The free plan includes RFP search, signal search and limited contact lookups.